**We use Claude task budgets on the first-party API and might move to AWS. Does "AWS" support them?**

That depends on which AWS offering you mean. Claude Platform on AWS, which Anthropic operates, has task budgets in beta. Amazon Bedrock does not support them.

Task budgets are also in beta on the Claude API, Google Cloud Vertex AI and Microsoft Foundry. The beta header value is `task-budgets-2026-03-13`:

```
anthropic-beta: task-budgets-2026-03-13
```

If the feature matters to your workload, Claude Platform on AWS is the AWS route that keeps it. Choosing Bedrock would mean calling the first-party Claude API for those requests or finding a different approach.